**Q: I heard eSentire cut threat analysis from 5 hours to 7 minutes and that the AI always agreed with its experts. Correct?**

The timing is right, but "always" overstates the agreement. According to Anthropic's December 9, 2025 article on how enterprises are building AI agents, the cybersecurity company eSentire compressed expert threat analysis from 5 hours to 7 minutes. Its AI-driven analysis aligned with its senior security experts 95% of the time, not in every case. Anthropic listed eSentire among the organizations that were seeing results from agents by treating them as core infrastructure.